# Faithful and faulty test rewrites compared

The Claude Code Migration Kit's prompt `prompts/00b-judge-setup.md` has Claude rewrite existing tests so that one harness, the judge, can evaluate both the original code and its port. The prompt sets out what a faithful rewrite does and which faults to look for.

| Aspect | Faithful rewrite | Faulty rewrite |
|---|---|---|
| Access | Same external interface for old and new: CLI, HTTP, file I/O or exported API | Imports a source-language internal function |
| Tolerance | As strict as the original test | Loosened |
| Fields | All still checked | One dropped |
| Values | Exact value checked | `assert truthy` in place of the exact value |

The access fault makes a test useless for judging: a test that imports an internal function dies with the old language and has no view of the new code. A sound assertion feeds the same inputs to both implementations, expects the same outputs and diffs them mechanically. For behavior that the old code clearly has but no test covers, the prompt accepts a small harness of a handful of real-world scenarios diffed against the original.

The other three faults are weakened assertions, and the prompt assigns them to two **adversarial reviewers**, who work in separate contexts on disjoint batches. When they confirm a weakening against the original test, the blame falls on the rewrite and not on the reviewer. The harness is then fixed and resampled.

Which model does the reviewing is settled in advance. The reviewers run on `[reviewer model]`, a placeholder filled from the Model plan signed off at the kit's feasibility gate. If they inherit the session's default model instead, the prompt counts that as a deviation that must be logged.